Browsing Reddit in Claude Desktop without first getting an API key or doing any configuration is what the Claude marketplace listing for one plugin promises. Its anonymous mode, the listing says, works instantly, a point placed under the heading "No API Keys Required." The plugin making this claim is Reddit MCP Buddy.